**The build-dashboard CSS palette has ten data colors, right?**

No, it has six. The stylesheet of the `/build-dashboard` skill, part of Anthropic's Data Analyst plugin in the anthropics/knowledge-work-plugins repository, defines its accent colors for data as the CSS variables `--color-1` through `--color-6`. In order they are #4C72B0, #DD8452, #55A868, #C44E52, #8172B3 and #937860.

```css
:root {
    /* Accent colors for data */
    --color-1: #4C72B0;
    --color-2: #DD8452;
    --color-3: #55A868;
    --color-4: #C44E52;
    --color-5: #8172B3;
    --color-6: #937860;
}
```

These six are separate from the status colors (`--positive`, `--negative` and `--neutral`), which form their own group on `:root`.